Developers who want to bring the Zoom Video SDK into a React app can use a set of ready-made hooks and components from the package `@zoom/videosdk-react`. The package is called the official React SDK in a React Hooks reference that belongs to the web Video SDK skill of the Zoom plugin. That plugin is a Claude plugin, listed among the partner-built ones in the knowledge-work-plugins repository that Anthropic keeps on GitHub.